**Deciding whether externally supplied hooks run**

Fatima administers her company's runners and wants to switch off every hook while she investigates slow turns. She tried deleting the scripts that Anthropic sent from a session's folder, but the next session had them again.

Managed settings are the control she needs. In Claude Code self-hosted environments (public beta on Team and Enterprise plans), Anthropic's control plane can supply hooks to sessions on Claude Code v2.1.229 or later, and the runner recreates their `hooks/.ccr-launcher/` subdirectory for each session. Those hooks are still governed by the managed settings that Claude Code applies. If Fatima sets `disableAllHooks` there, the supplied hooks don't run.

A second key matters as well: supplied hooks aren't among the categories that `allowManagedHooksOnly` keeps loaded. Sessions read `managed-settings.json` from the standard system path in the runner image, and how its keys combine with server-managed settings follows Claude Code's rules for managed sources.